**Q: The vendor promises "industry standard security" in its DPA. That should be good enough for dpa-review, shouldn't it?**

It isn't. The dpa-review skill, in the privacy-legal plugin of Anthropic's claude-for-legal repository, says that this phrase in a vendor's Data Processing Agreement "means nothing." In the controller-side review, where your company is the controller and the vendor processes its data, Claude is told to require something concrete instead. That can be an annex listing specific security controls, or a reference to a named standard. The skill gives SOC 2 and ISO 27001 as examples of such standards. Either route satisfies the requirement, while the bare phrase is recorded as a gap.